`evaluation` is an object that most, but not all, Claude Managed Agents tool-use events carry next to the top-level outcome field `evaluated_permission`. Its `type` names the permission policy that produced the outcome. When that policy is `auto`, where the server evaluates each call, the object also holds the server's determination in a nested `evaluated_permission` object. For `ask` and `deny` outcomes under `auto`, a `reason_code` is added:

```json
"evaluation": {
  "type": "auto",
  "evaluated_permission": { "type": "ask", "reason_code": "indeterminate" }
}
```